Staying below the input tokens per minute (ITPM) and output tokens per minute (OTPM) limits doesn't rule out 429 errors from the Claude API. If an organization's token usage on a model jumps quickly, or many requests arrive within a few seconds, requests can be rejected because usage grew too fast. The control that watches the pace of growth, as opposed to the absolute volume per minute, is the ramp limit.